**Cowork projects for weekly campaign reporting**

A Cowork project can be created in Claude Cowork from a working folder, the local folder that holds a campaign's exports, brief and decks. The project keeps three things attached: the data sources, the instructions, and the scheduled runs. Creating one is recommended when the same campaign will be reported on every week, as with a recurring ad performance recap.